Copying the whole environment of a launch script into each new container seemed like a safe shortcut to the developer of a sheet-music transcription service. She reasoned that the process handing out jobs would have put every needed value there already.

One value is absent. In self-hosted Claude Managed Agents (beta), `ant beta:worker poll` claims work items from the environment's queue and, with `--on-work`, calls a script for each one. For that script it sets `ANTHROPIC_SESSION_ID` and `ANTHROPIC_WORK_ID`, and it passes along `ANTHROPIC_ENVIRONMENT_ID` and `ANTHROPIC_ENVIRONMENT_KEY`.

`ANTHROPIC_WORK_SECRET`, which holds the work item's secret for its session, is different: the poller does not set it. You set it yourself by forwarding the work item's secret. Her blanket copy carries the four other variables and misses this one, so the launch step needs its own handling for `ANTHROPIC_WORK_SECRET`.